# Design Note: How Long Server State Lives in MCP Events

The three delivery modes of the MCP Events Extension (SEP-3415, created 2026-10-05, status Final) place different state on the server. The SEP's non-normative SDK guidance ties each kind of state to a lifetime.

**Poll: no state.** For each `events/poll` request, the SDK calls the author's check function, which finds changes since the cursor, and returns the result. The server is stateless.

**Push: the life of one request.** State is scoped to the long-lived `events/stream` request. Once that request closes, every polling loop and listener attached to it stops.

**Webhook with short TTLs: memory.** Short grants make in-memory state sufficient. A restart drops all webhook subscriptions, and clients recreate them at their next refresh, supplying the cursor they last persisted. Event types with a durable upstream pick up without gaps, while emit-only types (those with no check function) lose the events from the outage. The trade is deliberate: a short TTL plus refresh stands in for durable subscription storage.

**Webhook with long or no-expiry TTLs: storage.** A server configured this way MUST persist each subscription for as long as it granted. SDKs SHOULD refuse a no-expiry cap when the author has not wired up durable storage.

**An unresolved point for push.** A quiet stream has to be told apart from a dead one. SEP-3415 lists as an open question whether stream liveness belongs in the core MCP protocol, because `subscriptions/listen` and other long-lived requests share this transport concern. Should the core protocol define a keepalive with interval negotiation, the extension would defer to it. `notifications/events/heartbeat` would then remain only for advancing the cursor in quiet periods, a job that needs far less frequent messages.